**What did MCP do about working groups that went quiet?**

SEP-1302, created on 2025-08-05, addressed this for the Model Context Protocol (MCP) community. Many working groups under the older CWG (Community Working Group) and Steering models had become stale and no longer served a real purpose. The proposal responded by formalizing two roles per group, facilitators and optional maintainers, and by giving community moderators the right to retire groups. A facilitator is an informal role that shepherds or speaks for a group, while a maintainer officially represents the MCP steering group. With at least informal leadership in each group, a moderator can easily decide on retirement when everyone agrees to proceed. The SEP is Final and does not reflect later changes.